**What does a Claude Managed Agents client actually observe when a session runs into its budget cap? And can I interrupt it at that point?**

The session pauses and emits `session.status_idle`, with a `stop_reason` that says more about why the agent stopped. The primary thread also emits `session.thread_status_idle`. That second event appears even in a single-agent session, although thread status events otherwise show up mostly in multiagent ones.

Sending `user.interrupt` during this pause does nothing. The server accepts the event and ignores it, and it never appears among the session's events. An interrupt is normally echoed back on the stream, so code that waits for the echo needs an exception for the budget pause or it will keep waiting.